The date through which a Claude model's knowledge is most extensive and reliable is called its reliable knowledge cutoff, and Anthropic lists it separately from the training data cutoff. On one legacy Opus model both fall in January 2026. That model can receive a prompt that combines a photo of a chart with a written question, and it answers in text, since text is its output format. It is Claude Opus 4.7, with the Claude API ID `claude-opus-4-7`.